The data attributes `data-line-id`, `data-file`, `data-line-num` and `data-content` are placed on each diff line element in the playground skill's diff review template, found in anthropics/claude-plugins-official. They store the line's metadata so that the code review prompt can be generated from it. The template's example element is an added line:

```html
<div class="diff-line addition"
     data-line-id="0-1-5"
     data-file="src/utils/handler.py"
     data-line-num="45"
     data-content="subagent_id = tracker.register()">
```